`setCustomAccountName` is a TRES Finance GraphQL mutation that sets the name of an address book contact. It takes two `String` arguments: `identifier` holds the blockchain address and `labelValue` holds the contact name. The `tres-import-contacts` skill in the TRES Finance plugin for Claude Code calls it as shown here and requests `accountIdentifier` and `displayName` under `accountTxsSummary`.

```graphql
mutation SetContactName($identifier: String, $labelValue: String) {
  setCustomAccountName(identifier: $identifier, labelValue: $labelValue) {
    accountTxsSummary {
      accountIdentifier
      displayName
    }
  }
}
```